**The connector choice step in Claude**

The connector choice step is a question Claude can ask before using some connectors (MCP servers for apps and services), such as those for music, restaurant booking, and rides. The user sees the connectors that fit the request, and Claude waits for a choice even if one of them is already connected. Claude can skip the step when the user names the connector, has used it for that kind of request before, or has told Claude to use it. Other connected connectors can be used without this question.